**WebRTC mode in the Zoom Video SDK for Web gets switched on when you initialize the client, correct?**

Correct. You enable it through the options object passed as the third argument to `client.init()`, by setting `webrtc: true`. The Zoom plugin's video-sdk/web skill, part of a partner-built plugin in Anthropic's knowledge-work-plugins repository, describes WebRTC mode as direct peer-to-peer streaming with HD video support and gives this call:

```javascript
await client.init('en-US', 'Global', {
  patchJsMedia: true,
  webrtc: true  // Enable WebRTC mode
});
```

The example sets `patchJsMedia: true` alongside the WebRTC flag. Initialization comes before `client.join()` in the SDK's lifecycle, so this choice is made before the session is joined.